**Which Claude models did the early November 2026 watermark announcement cover, and were there caveats?**

The November 3, 2026 release notes named three models: Claude Mythos 5, Claude Opus 4.7, and Claude Sonnet 4.6. Text that they generated carried Anthropic's text watermark, with two qualifications.

First, the statement applied to the platforms listed in the Claude Help Center article "How Claude marks AI-generated content", so check that your platform appears there.

Second, Claude Sonnet 4.6 had a sampling exception. When a request to that model set `temperature`, `top_p`, or `top_k` to a non-default value, the generated text might not carry the watermark. The November 3 note attached this exception to Claude Sonnet 4.6 only, not to Claude Opus 4.7 or Claude Mythos 5.